RailCore, a connector in the Claude marketplace that answers Indian Railways questions, covers coach position on the platform. A Claude user can ask it where their own coach stops along the platform at a station. It can also say where the accessible coaches are, and both answers arrive within the Claude conversation.